Catching a client's life event before that client leaves the firm is the aim behind one part of an AI assistant built for financial advisors. When an inheritance, a job change, or a retirement comes up, the event is picked out and flagged so that the firm can reach out, and this detection covers every client conversation. The feature that does it is called Client Signals, and it belongs to Zocks.